**Running `/btw` while Claude is working**

`/btw`, the Claude Code command for side questions, is available while Claude is still processing a response. The side question runs independently and does not interrupt the main turn. It sees everything in the conversation up to that point with one exception, which is the reply Claude is still writing. A question about that unfinished reply can't draw on its text.